# Building up a hillclimb state file in three passes

This tutorial grows a hillclimb `state.json` (schema v2), the JSON file from which the eval report `report.html` is rendered. Field names use `snake_case`, and arrays keep their order. The sketches use TypeScript-style notation so that they can carry comments.

**Pass one: the required fields.** Three top-level arrays are mandatory. `metrics` says what each example is graded on, `variants` lists the versions being compared, and `examples` contains every row of the eval set.

```ts
{
  schema: "hillclimb/v2",
  metrics:  [{ id: "correct", kind: "binary" }],
  variants: [{ id: "baseline" }, { id: "v1" }],
  examples: [ /* one Example per eval row */ ],
}
```

The string `"hillclimb/v2"` identifies the schema. Because array order is preserved, position carries meaning in `variants`, where the baseline goes first. A state holding only the three required arrays already renders fine.

**Pass two: runtime columns.** Without `perf_fields`, the renderer surfaces its default set of runtime fields: `cost_usd`, `in_tokens`, `out_tokens`, `web_searches`, `tool_calls` and `latency_s`. Supplying an array of `PerfField` objects selects the runtime fields yourself.

```ts
perf_fields: [{ id: "latency_s" }, { id: "tool_calls" }],
```

**Pass three: the rubric.** `metrics_md` is an optional string of free-text markdown that describes how grading works.

```ts
metrics_md: "**correct**: the answer matches the reference.",
```

You can stop after any pass. Fields not marked required are optional, and the renderer displays whatever it finds and hides the rest. A fully loaded state with reps, splits, judge explanations, attachments and confidence intervals gets all of those rendered as well.